# How to connect Ontora to Claude and run an interview campaign

The Ontora connector lets you organize employee interviews through Claude. Ontora groups those interviews into interview campaigns, each of which is a set of interviews built around one shared topic.

## Connect

1. Check the region where your Ontora workspace is hosted, and choose the EU or US connection to match it.
2. Sign in with your Ontora account.
3. Select the workspaces that you want to connect.

What you can reach through the connector follows your Ontora workspace membership and permissions.

## Run the campaign

1. Define what you want to learn from employees.
2. Create the campaign, and edit it as needed.
3. Add the participants.
4. Start the campaign. Ontora's listing in the Claude marketplace warns that starting a campaign can send invitations to participants, so review who has been added before you take this step.
5. Track progress as the interviews go on.
6. Pause or resume the campaign when you need to.

## Tools for campaigns and participants

The connector's listed tools include these eleven for campaign and participant work:

- Campaigns: `create_campaign`, `get_campaign`, `list_campaigns`, `pause_campaign`, `resume_campaign`
- People: `add_contacts`, `find_participants`
- Progress and coverage: `get_progress`, `get_campaign_coverage`
- Interviews: `get_interview_guide`, `list_campaign_conversations`